# Questions and answers: what a Cowork project keeps

These answers apply where an organization deploys Claude Desktop with its own model provider.

**If I archive a Cowork project, is its memory gone?**
No. In this kind of deployment, archiving preserves the project's name, instructions, links, and memory. Choose **Unarchive** in the **Archived** tab of the Projects page to get the project back.

**Can I go on working in an archived project's chats?**
If your organization has turned on the project coordinator, you can read the chats and tasks, and continuing them requires unarchiving first. That includes projects archived in an earlier version.

**Why would a project's chats and tasks disappear?**
Your organization can set a period after which Claude Desktop deletes old ones. For a project, deletion comes once nobody has used it for that long, and it includes the files that Claude saved in those chats and tasks outside your folders. The project's other files, instructions, and memory are kept with the project.

**Do artifacts go with them?**
Artifacts that Claude made in a task stay. Those from a chat stay if you used them within the period.

**Can a chat's artifacts last longer?**
They can stay up to 30 days more while a scheduled task's run is overdue or still going. The same holds after the last run of a scheduled task that is on failed or started without one of its folders. A task in a paused project doesn't count for this.